The largest positive and the largest negative patch on a binder's surface can each be described by two numbers, residue count and solvent-exposed area in Å². Only side chains with relative solvent-accessible surface area over 25% take part, with Asp and Glu scored −1, Lys and Arg +1, and His +0.1. Their charged atoms are grouped by distance, single-linkage at 6–8 Å being the example given. This method for charge patches comes from the developability reference in Anthropic's Binder Gauntlet skill, found in anthropics/life-sciences on GitHub.